**From an idea to a published app in one conversation**

Going from an idea to an app that works and is published, all within a single conversation, is the outcome claimed by Softr's listing in the Claude marketplace. The listing attributes this to Claude having direct access to the workspace where the user's Softr projects live. That access comes from the Softr connector for Claude; Softr itself is an AI app builder.